Lucia's marketing app has Claude draft newsletters by calling a tool whose input contains the full text. Her editors want to watch the draft appear while it's being written, not only once the tool call is finished.

Fine-grained tool streaming on the Claude API fits this need. Ordinary streaming already lets an agent loop act on each tool call as soon as that call finishes arriving. Fine-grained tool streaming goes a step further and streams each tool's input as it's written, so her interface has something to show earlier.

The caution is that the input may not be valid JSON until it's complete. Lucia can display the incoming pieces as a preview, but her code shouldn't count on parsing a partial input as JSON, and it should use the completed input when it runs the tool.